A newsroom's research agents reach the Claude API through an in-house proxy, whose address the developer put in an environment variable on the server. Turns on the current model work. Saving an agent with a model newer than the server fails with `model is not supported`.

The proxy is a place to look. On a self-hosted Claude Managed Agents server using the default `inference.provider` value, `anthropic`, the server usually finds a model newer than its release in the provider's model list. A gateway named in `ANTHROPIC_BASE_URL` might not serve that list. The server then hasn't found the model and rejects the save.

First, check whether the gateway serves the model list. To use the model without the list, add a model entry to the server's settings, set its `effort_default` so that it doesn't inherit an earlier model's default effort level, and restart the servers.